# Questions and answers: keeping a synced plugin off in Cowork and in the terminal

A synced plugin is one that is turned on for a claude.ai account and loads in Claude Code under the id `<name>@synced`.

**My plugin has `defaultEnabled: false`. Why did it load in Cowork?**
If the session is a cloud Cowork session that was started from a claude.ai chat, Claude Code disregards `defaultEnabled: false` when it loads a synced plugin.

**How do I keep it off in that kind of session?**
Turn the plugin off for your account on claude.ai. That option is unavailable if your organization requires the plugin.

**I turned it off partway through a cloud Cowork session. Must I start over?**
Not immediately. Whether you switched the plugin on or off, continue working in the session. If a few messages pass with no change, start a new session.

**What is the way to disable one synced plugin from Claude Code itself?**
Run `claude plugin disable <name>@synced` in your shell, or open `/plugin` in a session and use the **Installed** tab. Both record `"<name>@synced": false` in the user-level `enabledPlugins` setting.

**The command refused. What happened?**
Your organization has marked the plugin as required on claude.ai, and the command printed `Plugin "<name>@synced" is required by your organization and can't be disabled here. Contact your admin to change it.` A required plugin loads even when you had disabled it before.

**Can I check for that in advance?**
Yes. Run `claude plugin list` and look for the marker `required by your org`.